`nextOffset` and `hasMore` are the two values computed in the pagination example of the mcp-builder skill's Node/TypeScript MCP Server Implementation Guide (SDK v2). `nextOffset` is the current `offset` plus the number of users returned. `hasMore` is true when the upstream `data.total` is greater than `nextOffset`. A conditional spread then adds `next_offset` to the page object only when `hasMore` is true.

```typescript
const nextOffset = offset + users.length;
const hasMore = data.total > nextOffset;
// inside the page object:
...(hasMore ? { next_offset: nextOffset } : {})
```